A fitness-coaching company wrapped its Claude SDK calls in a hand-written helper that notices a declined request and tries a second model. Now a new service in another programming language needs the same behavior, and someone proposes translating the helper line by line.

Client-side fallback on Claude Platform covers this job. It is middleware in the SDKs for falling back after a refusal, and it has retry rules of its own, which the team should read before replacing the helper. A line-by-line port of middleware setup is risky for a specific reason: the middleware's names and options are given for each SDK, and it differs by language. For each service, the team should look up the names, options and differences for that service's SDK. The alternative is server-side fallback, which uses the `fallbacks` request field.